Priya runs IT for a design agency. A colleague says the custom role her team holds used to allow something it no longer does, and Priya has been comparing old screenshots to work out what changed.

The Claude Compliance API activity feed records this kind of change. When a permission is taken off an RBAC (role-based access control) custom role, the feed logs an `rbac_role_permission_removed` activity:

```
GET /v1/compliance/activities?activity_types[]=rbac_role_permission_removed
```

Each entry names the role in `role_id`, the action that was permitted in `action`, and the resource through `resource_id` and `resource_type`, the latter being the type of resource the permission applied to. Priya matches `role_id` to the team's role and reads `actor` and `created_at` for who and when. One caution applies: removal requests also log permissions the role already lacked.